**Does Anthropic's certification list describe a Pro account using Claude Code?**

*Question:* I saw the certifications listed in the Claude Help Center. I use Claude Code with my Pro plan, and since it's a developer tool I assumed it counts as a commercial product and that list is about me. Correct?

*Answer:* That assumption doesn't hold. The Claude Help Center's list of Anthropic's certifications is about commercial products, such as Claude for Work and the Anthropic API. Claude Pro is a consumer product, as are Claude Free and Max, and consumer products are covered separately.

Using Claude Code doesn't move you into the other group. When an account on the Free, Pro or Max plan uses Claude Code, it is covered by the separate information on consumer products, so look there for your case.